**Q: I've been told the Computer Use Demo in Claude Quickstarts supports a toolset where every computer action is its own named tool. Is that accurate?**

It is. The Computer Use Demo, in the GitHub repository anthropics/claude-quickstarts, provides an environment and tools that Claude can use to control a desktop computer, and it demonstrates Claude's computer use capabilities. It includes support for the `computer_toolset_20260801` toolset shape, which the repository's README describes as the latest. In that shape, each computer action is a member tool of the toolset, and the model calls the member tool by name. The demo is containerized, unlike the separate Computer Use Best Practices quickstart.